**`claude-opus-4-1-20250805` after August 5, 2026**

`claude-opus-4-1-20250805` is the model ID of Claude Opus 4.1, which was retired on August 5, 2026. From that date, every request to it on the Claude API returns an error. Anthropic recommended upgrading to Claude Opus 5 (`claude-opus-5`). One exception exists for researchers, who can ask for ongoing access through the External Researcher Access Program.